An engineer at a company that makes an implant is reading a draft trial plan and notices that the safety tables say nothing about the hardware failing. For device trials, the clinical-trial-protocol skill in Anthropic's life-sciences repository includes a part of the safety analyses on device-related complications. It has four items. The first is device malfunctions, reported by frequency and type. The second is device-related infections. The third is the need for device removal or revision. The fourth is a comparison to predicate device rates, and this one is conditional: it is made if those rates are available. The engineer can ask for the draft to cover all four, leaving out the comparison only when no predicate device rates can be found.